Marcus leads support engineering at a home-appliance company. He is retiring a Claude agent on AWS and wants his handover note to list which tools it had and how their permissions were set.

The beta Archive Agent endpoint of Claude Managed Agents on Amazon Bedrock (`POST /anthropic/v1/agents/{agent_id}/archive`) returns the agent with its `tools` list. Anthropic's example holds two entries:

```json
"tools": [
  {
    "configs": [],
    "default_config": {
      "enabled": true,
      "permission_policy": {"type": "always_ask"}
    },
    "type": "agent_toolset_20260401"
  },
  {
    "configs": [],
    "default_config": {
      "enabled": true,
      "permission_policy": {"type": "always_ask"}
    },
    "mcp_server_name": "example-mcp",
    "type": "mcp_toolset"
  }
]
```

One entry has the type `agent_toolset_20260401`. The other, `mcp_toolset`, names its MCP (Model Context Protocol) server in `mcp_server_name`. Each carries `configs` and a `default_config` with `enabled` and a `permission_policy`. Marcus records the `type`, `default_config.enabled` and `default_config.permission_policy.type` of every entry.